**`GET /v1/organizations/plugin_marketplaces` as an ID lookup**

With `GET /v1/organizations/plugin_marketplaces`, a Claude Enterprise administrator using the Plugins API can look up the ID of a plugin marketplace. That ID has two typical uses: narrowing the plugin list to one marketplace, and uploading a plugin into it. The lookup works for a marketplace that does not contain any plugin yet. One marketplace is an exception to note: the library marketplace is absent from the results until something has been created in it for the first time, whether that happened in claude.ai or through the Plugins API. The call takes an Enterprise Admin API key with the `read:plugins` scope.